A farm management chat app streams Claude's replies, and its developer wants to display "Looking for a tool matching: weather" whenever Claude goes hunting through the catalog. He needs to know where that text shows up in the stream.

With the Claude API's tool search tool, which finds and loads tool definitions on demand, the search call opens with a `content_block_start` event containing a `server_tool_use` block. The search pattern follows in `content_block_delta` events of type `input_json_delta`, inside `partial_json`:

```sse
event: content_block_start
data: {"type": "content_block_start", "index": 1, "content_block": {"type": "server_tool_use", "id": "srvtoolu_xyz789", "name": "tool_search_tool_regex"}}

event: content_block_delta
data: {"type": "content_block_delta", "index": 1, "delta": {"type": "input_json_delta", "partial_json": "{\"pattern\":\"weather\"}"}}
```

His handler can recognize the regex search by the block's `name`, `tool_search_tool_regex`, and then read the pattern, here `{"pattern":"weather"}`, from the deltas that share the same `index`.